# Annotated event history: two usage snapshots from one session

This example follows a multiagent session in Claude Managed Agents (beta, header `managed-agents-2026-04-01`). The session runs a translation job on several threads and has a budget, meaning a cap on its spend. Only the moments that matter for cost and errors are listed.

**While the threads work.** Several minutes pass with no `session.usage` event. The gap is normal, because a session emits this event on idle transitions and never on a timer.

**An error occurs.** A `session.error` event enters the history. Sessions report their errors through this event type, so it is worth searching for whenever a run goes wrong.

**A thread reaches the budget.** The thread pauses, and the session emits `session.usage`. This snapshot has two parts: the cumulative `usage` object and the session's `budget`. A session without a budget would send the `usage` object alone.

**The session goes idle.** A `session.usage` event comes immediately before the transition. The stop reason makes no difference; the event is sent in every case.

A client listening to the session stream receives these snapshots as they happen, and a client that reads the event history later finds them there too. Neither has to poll the session.

Suppose the last snapshot's `usage` contains this value:

```json
"list_cost": {
  "amount": "187",
  "currency": "USD"
}
```

The session's consumption, priced at public list rates, is 187 cents, or $1.87. Each thread's own `usage` also carries `list_cost` and `active_seconds`, but adding the thread costs won't reproduce this number exactly. Thread figures leave out the session's running-time cost, and each is rounded independently. The session's value is the authoritative one.